**Same block, different product, and now it's not allowed?**

*This `search_result` block is fine inside a user message on Claude's Messages API. I assumed a `user.message` event in Managed Agents would take it as well. What am I missing?*

```json
{
  "type": "search_result",
  "source": "https://docs.company.com/guide",
  "title": "User Guide",
  "content": [{ "type": "text", "text": "Important documentation..." }],
  "citations": { "enabled": true }
}
```

Your block is well formed, and the problem is where you put it. Managed Agents does not accept `search_result` blocks in `user.message` events. Tool results are the only way search results get into a Managed Agents session, so return the block from a tool, for example in a `user.custom_tool_result` event. Keep the `citations` field with `enabled` set to `true`, since Managed Agents needs it on each block. The agent's `agent.message` events still won't include citations.